Claude 2.0, Claude 2.1, and Claude Sonnet 3 are retired models. Anthropic retired all three together on July 21, 2025. Retirement means the models no longer serve requests: every request sent to Claude 2.0, Claude 2.1, or Claude Sonnet 3 on the Claude API returns an error.